Blueprints, in Alter Domus's Claude-powered document processing engine, are the per-document-type definitions of what to extract and how to validate it, and the operations teams own them. Those teams tune classification and extraction without writing code or waiting on engineering. A Blueprint built by one team is shared with the rest. Anthropic's case study says that, as a result, a new document format is a configuration change rather than a script to write and maintain.